Walter retired from teaching last spring and keeps money at more than one bank. He would like to ask Claude what he has and where it sits, and he wants to know whether an add-on can link a bank and show a balance.

Era Context, the personal finance plugin in the Claude marketplace, lists three tools that bear on his question. Two carry the accounts prefix and one carries the connections prefix:

```
accounts__check_account_balance
accounts__list_financial_accounts
connections__connect_bank_account
```

The names line up with Walter's three needs. Linking a bank corresponds to `connections__connect_bank_account`, seeing his accounts corresponds to `accounts__list_financial_accounts`, and checking an amount corresponds to `accounts__check_account_balance`. These three are the only account and connection tools among the 24 that Era Context lists. To try them, Walter would start from the "Add to Claude" link on the plugin's listing.